An engineering manager is reviewing three notes from one week: a broken deploy that got fixed, a two-day hunt that ended without an answer, and a remark that a command-line tool misbehaved. She wonders whether they all belong in the same format.

The `lessons.md` template in Anthropic's On-Call Kit, which shapes the team's living incident log, says they do not. It defines three kinds of entry:

- **Incident entry**, the default, for a resolved incident or a hypothesis that died.
- **Investigation entry**, for a long or inconclusive investigation whose trail is worth keeping.
- **GOTCHA one-liner**, for a tool or environment surprise that is not an incident.

So the fixed deploy becomes an incident entry, the unresolved hunt becomes an investigation entry, and the misbehaving tool gets a single GOTCHA line.